A freelance illustrator in Manchester has never opened a Claude account. She has heard that public websites feed AI training, and she wants to know what she could ask Anthropic to do about personal details from her portfolio page.

Laws like the GDPR and UK GDPR give individuals certain rights related to their personal data. These include the right to object to the processing of the data and the right to request its erasure or correction. Anthropic's Non-User Privacy Policy gives more details, so that is the document for her to read before making a privacy rights request about training data. She should also know that privacy rights are not absolute: Anthropic may decline a request when it has a lawful reason, and its ability to identify one person's information in training data is limited.